**`max_tokens` on the Claude API**

`max_tokens` is a hard cap, enforced by the Claude API, on how many tokens the model can emit on a given turn. It is a stop rather than a signal, meaning that it acts from outside and the model doesn't see it. Because of that, lowering `max_tokens` doesn't necessarily make the model write less. It determines only where output gets cut off.